**Is there one official course that covers the Claude API end to end, or do I have to piece it together from tutorials?**

Claude Academy has a course called "Building with the Claude API" that spans the full range of working with Anthropic models through the Claude API. Its topics are prompting, tool use, retrieval-augmented generation (RAG), agents, the Model Context Protocol (MCP) and production patterns, and it runs from basic usage through advanced agent architectures. One warning applies before you plan around it: the course page carries a notice that the course is retiring soon, along with a "What replaces it" pointer. Check that pointer if you intend to study later or to recommend the course to a team.